**Walkthrough: downloading a Claude Doc as Word files**

A Claude Doc is an Artifact whose `artifact_type` is `claude_docs`. To get its text through the Compliance API, call Download Code Artifact Content. A first attempt without a query parameter fails:

```bash
curl https://api.anthropic.com/v1/compliance/apps/code/artifacts/$ARTIFACT_ID/content \
    -H 'anthropic-version: 2026-10-21' \
    -H "Authorization: Bearer $ANTHROPIC_COMPLIANCE_API_KEY"
```

The answer is `422` with `multi_file_unavailable`, because Docs and Claude Sheets require `multi_file_format=zip`. The same code appears for other Artifacts whose latest version cannot be returned as a single file; add the parameter when the error's message says to. The similar `file_set_unavailable` never concerns a Doc or Sheet. It arises when a ZIP request for another Artifact meets a file path the API cannot export, and it should not be retried.

The corrected request:

```bash
curl "https://api.anthropic.com/v1/compliance/apps/code/artifacts/$ARTIFACT_ID/content?multi_file_format=zip" \
    -H 'anthropic-version: 2026-10-21' \
    -H "Authorization: Bearer $ANTHROPIC_COMPLIANCE_API_KEY" \
    -o doc.zip
```

The Doc's current content streams back in chunks with no `Content-Length`. `Content-Type` is `application/zip`, `Cache-Control` is `no-store, private`, and `Content-Disposition` has the RFC 5987 form `attachment; filename*=utf-8''<name>` with `<name>` set to `{artifact_id}.zip`. A download that is not a ZIP would instead have the stored MIME type and the name `{artifact_id}.txt`, regardless of what it contains.

Inside `doc.zip` there is no `files.json`. Each text tab is a Word file named `NN-<tab id>.docx`, in tab order, with `NN` counting from `01`. Three text tabs give files beginning `01-`, `02-` and `03-`. A Doc with only one text tab gives `01-document.docx`.